**Docs scopes in Zoom MCP testing: `docs:write:import`, `docs_import:write`, `docs:read:export`**

Under user OAuth, the scope `docs:write:import` worked in testing, whereas a runtime error under server-to-server (S2S) auth surfaced `docs_import:write` aliasing; both results concern the Zoom MCP tool `create_file_with_content`. A third docs scope, `docs:read:export`, was named in the missing-scope error from `get_file_content`. The Zoom plugin in anthropics/knowledge-work-plugins lists these findings in its MCP error reference.